The `ant apply` feature, which lets developers manage agents as code through Anthropic's ant CLI, carries three labels in Anthropic's changelog. Its surface is CLI, its department is Engineering, and its account type is API. The entry is dated September 3, 2026 and covers version 1.30.0 of the ant CLI, which added the command.